# Why the Model Context Protocol Has a Contributor Ladder

A contributor ladder is a defined sequence of project roles, each with its own responsibilities and criteria for advancement. The Model Context Protocol (MCP) project set out its ladder in SEP-2148, "MCP Contributor Ladder", a Process proposal created on 2026-01-15. Its status is Final, so it stands as a historical record of the design as accepted and does not reflect later changes.

## The problem with informal promotion

SEP-2148 starts from the claim that informal advancement produces inconsistency and opacity. It credits a formal ladder with four benefits:

- Everyone involved has clear expectations.
- The community shares a vocabulary for discussing advancement.
- Advancement decisions carry accountability.
- Contributors can nominate themselves, which reduces gatekeeping.

## Where the design came from

Kubernetes community membership structures served as the model. SEP-2148 adapted them to MCP's needs and to the project's stage of development.

## What a timeline means

Clear expectations should not be mistaken for automatic promotion. The minimum timelines in SEP-2148 are floors, not targets. A contributor who has served the minimum period becomes eligible to be considered for the next role, and that is all the elapsed time establishes. It does not entitle the person to advance.

## Effect on people already in the project

SEP-2148 introduced new processes and left existing structures unmodified. People who were already contributing to MCP keep the access and standing they had.